The `Authorization` header of a Create External Key request on Google Cloud (Anthropic managed) holds a Google access token instead of an Anthropic API key. Create External Key is the beta Claude API endpoint that creates an external key config. In curl, the token is produced inline by the command `gcloud auth application-default print-access-token`, and its output is placed after the word `Bearer`.

```bash
-H "Authorization: Bearer $(gcloud auth application-default print-access-token)"
```